**Having Claude Tag act as you in Slack**

To have Claude Tag work with your own credentials, your claude.ai connectors, and any MCP servers you've added, you need a session that runs on your account, much as Claude Code on the web does. Such a session is limited to whatever your accounts can reach, and its work appears under your name. Pull requests are the exception, since the Claude GitHub App authors them. Provided you've connected a Claude account and an Owner hasn't turned DMs off, you get this in a one-to-one DM with `@Claude`.